A retail analytics assistant runs on Claude Models on Google Cloud (Google managed). Its quick requests go out with the `fast-mode-2026-02-01` beta, and whenever Claude declines one, the slower resend to a backup model fails with a 400 error.

On this platform, a standard-speed request that includes the `fast-mode-2026-02-01` beta returns a 400 error. With client-side fallback, where SDK middleware retries a refused request on another model, the retry would send the beta again. A retry that drops to standard speed therefore hits the error. A hand-written retry that keeps the beta while deleting `speed` has the same problem.

The fix is to stop sending `fast-mode-2026-02-01`, and nothing is lost, because fast mode does not need that beta on the Google-managed platform. For the retry itself, middleware entries set `speed` to `null`, and a hand-written retry deletes `speed`.